A pull request that cannot be matched to a workstream with confidence goes into a catch-all row on the status page, with its basis noted; it is not filed under a guess. Matches are drawn from the tracker's milestones and from the conventions that the project follows for branches and titles, such as `(ABC-12)` in a PR title or a branch like `<user>/abc-12-...`. This mapping rule is set by the project-artifact skill in the anthropics/claude-plugins-official repository.